**Q: Where exactly does `alias_httpx()` go? Code, please. This is an app on Anthropic Python SDK v1.**

Put it in the very first lines of your application's entry point:

```python
# the very first lines of your entry point
import httpx2

httpx2.alias_httpx()

import httpx  # this is now the httpx2 module

assert httpx.Client is httpx2.Client
```

SDK v1 runs on `httpx2`, a fork of `httpx`. After the call, any `import httpx` in the process yields the `httpx2` module, which is why `httpx.Client is httpx2.Client` is true. Placement matters because `httpx2.alias_httpx()` raises a `RuntimeError` if `httpx` has already been imported. Use this pattern in applications only, since a library should never call it for its users.